**Q: I'm new to this and trying the Zoom plugin's "Send Raw Audio" code. Am I right that I can skip giving the mic a file for now?**

You're right. In the registration code of that Zoom Video SDK for Windows example (anthropics/knowledge-work-plugins), assigning an audio file to the `VirtualMic`, the example's virtual microphone class, is optional, and the line is commented out. Without an open file, the class generates a 440 Hz sine wave and sends that.

When you do want file playback, call `SetAudioFile` right after creating the mic and before `setExternalAudioSource()`:

```cpp
VirtualMic* virtualMic = new VirtualMic();

virtualMic->SetAudioFile("audio.pcm");

ZoomVideoSDKErrors err = audioHelper->setExternalAudioSource(virtualMic);
```

The file holds raw PCM audio: 16-bit signed, little-endian, mono, 32000 Hz.